# How to check legacy-era behavior with the MCP Inspector's test servers

The legacy era is MCP before the 2026-07-28 revision, and `legacy` is the MCP Inspector's default Protocol Era. These steps exercise subscriptions, tasks and events on it.

Build the composable test servers once:

```bash
git clone https://github.com/modelcontextprotocol/inspector
cd inspector && npm install && npm run build
cd clients/web && npm run test-servers:build && cd ../..
```

Start each server from the repo root, then add the URL it prints on stderr with the era set to `legacy`:

```bash
node test-servers/build/server-composable.js --config test-servers/configs/<name>.json
```

1. **Subscriptions.** Start `test-servers/configs/subscriptions-legacy-http.json` and click **Subscribe** on a resource. The Inspector sends `resources/subscribe` and lists the URI with no stream badge. Call the server's `update_resource` tool to drive the round-trip. A changed resource makes the server emit `notifications/resources/updated`, and the tile gets its last-updated time.
2. **Tasks.** Start `test-servers/configs/tasks-legacy-http.json` and run a tool with **Run as task** switched on. Expect `tasks/list` to populate the Tasks tab, `tasks/get` to poll, and a blocking `tasks/result` to fetch the finished payload. Pressing **Cancel** produces `tasks/cancel`.
3. **Events.** Start `test-servers/configs/events-legacy-http.json`. This legacy server breaks conformance by advertising the modern-only Events extension. The Inspector still shows no Events tab and sends no `events/*` request, even with the extension declared in `initialize`. The `get_event_stats` tool confirms this by reporting `legacyRequests: 0`.

For comparison on the modern era, each check has a matching config in the same folder: `subscriptions-modern-http.json`, `tasks-modern-http.json` (with the tools `modern_task` and `modern_input_task`) and `events-modern-http.json`.